# Reviewer briefing: the committed private key in sandbox-runtime's test fixtures

Anyone reading through anthropics/sandbox-runtime, the GitHub repository for Anthropic's OS-level sandboxing tool `srt`, will come across a private key checked in at `test/fixtures/tls-terminate/ca.key`. Its presence there is deliberate. The key and its companion certificate, `ca.crt`, make up the tlsTerminate test fixture CA, a test-only certificate authority (CA) that is self-signed.

**Trust status.** According to the fixture's README, the key "is never used outside the test suite and must never be trusted by anything." The certificate carries the same warning in its subject, which was set with `-subj '/CN=srt-test-ca DO NOT TRUST/O=sandbox-runtime test fixture'`.

**Tests that depend on it.** Two test files are tied to the fixture. `test/sandbox/mitm-ca.test.ts` uses the CA. `mitm-leaf.test.ts` contains an `openssl verify -x509_strict` test, which accepts the CA as an issuer because the certificate is v3 and has basicConstraints and a subject key identifier (SKI). Those properties come from three extension options given at generation time:

```sh
-addext 'basicConstraints=critical,CA:TRUE'
-addext 'keyUsage=critical,keyCertSign,cRLSign'
-addext 'subjectKeyIdentifier=hash'
```

**Origin of the files.** Both files were produced by one OpenSSL invocation. It began as shown below and continued with the `-subj` value and the three `-addext` options above:

```sh
openssl req -x509 -newkey rsa:2048 -nodes -sha256 -keyout ca.key -out ca.crt -days 36500
```

**Replacement procedure.** Should `ca.crt` and `ca.key` ever go missing or need rotating, the README's instruction is to run that same full command again.